`waitForSDK()` is a helper in the partner-built Zoom plugin's `build-zoom-video-sdk-app` skill. It fixes a race condition: when the Zoom Video SDK's CDN build is used with `<script type="module">`, the SDK may not be loaded yet. The helper checks every 100 ms for the `WebVideoSDK` global and rejects with "SDK failed to load" after a default timeout of 10,000 ms.

```javascript
function waitForSDK(timeout = 10000) {
  return new Promise((resolve, reject) => {
    if (typeof WebVideoSDK !== 'undefined') {
      resolve();
      return;
    }
    const start = Date.now();
    const check = setInterval(() => {
      if (typeof WebVideoSDK !== 'undefined') {
        clearInterval(check);
        resolve();
      } else if (Date.now() - start > timeout) {
        clearInterval(check);
        reject(new Error('SDK failed to load'));
      }
    }, 100);
  });
}
```